When a request to delete an external key config in the Claude API comes back with HTTP status 400, look at `error.details.error_code` in the body. The beta organization endpoint Delete External Key has one endpoint-specific code paired with status 400, and it is `external_key_in_workspace_policy`. The general HTTP errors that any method can return remain possible on this call as well.